**Say I accept one of the follow-up analyses after the prep is written. Do I end up juggling two documents? And what if I ignore the offer?**

You keep a single file. The /pre-meeting skill in Claude for Financial Advisors has Claude run only the follow-ups you accept and fold each result into the prep doc already written. A result goes into the Further reads block of Portfolio Review, or into Talking Points where it belongs there, and accepted research topics are included in that rule. Claude is told never to produce a second document or tack on a trailing section. Should you decline or simply not answer, the doc stands as written, and nothing in it is marked pending on that account.